Recipe-testing sessions at a meal-kit company often sit untouched for days with drafts in their working folder. Following a database restore, a developer wants to be sure that starting sandboxes won't wipe those drafts.

In self-hosted Claude Managed Agents, idle sessions can lose `/workspace` when sandboxes start after a restore, unless the retention value is `0`. The setting is `CMA_SANDBOX_WORKSPACE_KEEP` in `.env` on Docker Compose, and `dispatcher.retentionDays` in each sandbox values file on Kubernetes.

The developer first notes the usual value, if one was set, so that it can go back later. Next, the value is set to `0` in the files of the release being started, even if they lack the line. In `.env`:

```
CMA_SANDBOX_WORKSPACE_KEEP=0
```

A `CMA_SANDBOX_WORKSPACE_KEEP` exported in a terminal overrides `.env`. In that case the developer notes the exported value instead and unsets it in the terminal used to start the servers.